An overnight job on Azure Kubernetes Service tags thousands of museum catalog entries with the Claude API and runs for hours. Its developer sees `"token_lifetime_seconds": 600` in the configuration, compares it with an Entra token that lasts over an hour, and starts writing a timer to rebuild the client every nine minutes.

The timer is unnecessary. In Workload Identity Federation, a federation rule matches an Entra token's claims so it can be exchanged for an Anthropic access token, which begins with `sk-ant-oat01-`. The rule's `token_lifetime_seconds` governs that Anthropic access token and has no bearing on the Entra token's lifetime. Entra `client_credentials` tokens on the AKS path default to 60 to 90 minutes.

The Anthropic SDK renews the access token itself. In the Python SDK, it calls the function passed as `identity_token_provider` again at each refresh.